The team behind a recipe app has an agent that pulls nutrition data from two known supplier sites. During code review, someone asks which other hosts the agent's sandbox can reach, and nobody knows, because the configuration says nothing about network access.

In Claude Managed Agents, the answer lives in the environment, the config that describes the sandbox. Its `networking` setting should always be set explicitly and not left to the API default. The preferred choice is `limited`, with only what the job needs allowed. For the recipe app, that means choosing `limited` and listing the two supplier hosts in `allowed_hosts`.

The other choice, `unrestricted`, is meant only for an agent that must reach hosts the developer can't list in advance. Since this team knows both of its suppliers ahead of time, `unrestricted` does not fit the job.